**My script loops over `client.files.list().data` and some of my uploads never show up. Did the Claude Files API lose them?**

Check the `.data` access first. In the Anthropic Python SDK, that attribute on the list result contains only the first page of files, so anything on a later page is left out of your loop. Drop `.data` and iterate the result itself, which makes the SDK page through everything automatically.

```python
import anthropic

client = anthropic.Anthropic()

# First page only
for f in client.files.list().data:
    print(f.id, f.filename)

# All pages
for f in client.files.list():
    print(f.id, f.filename)
```

Reserve `.data` for the case where the first page is all you want. Both forms use `client.files`, which needs SDK 0.124.0 or later and no beta header.